Halfway through a refactor in his terminal, Tomás decides he would rather continue in a windowed app. Until now he has launched the Claude desktop app by hand and hunted for the right project folder each time.

The `--desktop` flag of Claude Code removes that step. It was added in version 2.1.285 on September 29, 2026. Used alone, it opens the Claude desktop app on the current directory. Combined with `--continue` or `--resume <id>`, it opens the app on a session instead:

```bash
claude --desktop
claude --desktop --continue
claude --desktop --resume <id>
```

Tomás runs the first form from his project folder when he only wants the app pointed at that folder. To carry his conversation over, he adds `--continue`, or passes the session's ID with `--resume`.